**All the subagents we wrote ourselves show up as "custom" in our Claude Code dashboards. How do I get the real names?**

That substitution is Claude Code's default. On the `claude_code.subagent_completed` OpenTelemetry event, `agent_type` reports the name verbatim for built-in agents and for agents that come from official-marketplace plugins. Every other agent name becomes `"custom"`.

To get the real names, set `OTEL_LOG_TOOL_DETAILS=1` in the environment alongside your telemetry settings:

```bash
export CLAUDE_CODE_ENABLE_TELEMETRY=1
export OTEL_LOG_TOOL_DETAILS=1
claude
```

The variable affects more than `agent_type`. On this same event it also stops plugin names from outside the official marketplace being replaced with `"third-party"` in `plugin.name`.